Two questions sort any Claude API tool into its category. First, who runs the code? If Anthropic does, the tool is server-executed. If the application does, it receives a `tool_use` block and answers with a `tool_result` block, and a second question applies: who wrote the schema? A schema written by the developer makes it a user-defined tool, and one published by Anthropic makes it an Anthropic-schema tool. Execution is identical for those last two.